**Does the trailing slash matter in Claude Tag `path_prefixes`?**

It does. In the Claude Tag API (beta, Claude Enterprise only), a Bundle credential's `path_prefixes` list chooses which paths get the credential, and each entry is compared as plain leading text.

- `/v1/data` matches any path that begins with those characters, so `/v1/data-2` matches too.
- `/v1/data/` matches paths under `/v1/data/`, but not `/v1/data` itself.

An empty list matches every path. If you send JSON `null` for the field, the API stores an empty list, so `null` also means every path.

Path prefixes aren't a substitute for the permissions of the service that Claude calls. Limit what the secret can do at that service as well.